An engineering director has brought in contractors and wants their setup to differ from employees': one permitted model, no automatic app updates, and a visible label in Claude Desktop marking it as a contractor build.

A single Claude apps gateway policy in `gateway.yaml` covers this. It matches the identity-provider group and holds Claude Desktop keys next to the group's `cli` settings:

```yaml
managed:
  policies:
    - match: { groups: [eng-contractors] }
      cli:
        availableModels: [claude-sonnet-4-6]
        enforceAvailableModels: true
      desktop:
        isLocalDevMcpEnabled: false
        disableAutoUpdates: true
        banner: { enabled: true, text: "Contractor build: internal use only" }
```

The `cli` block lists `claude-sonnet-4-6`, and the gateway derives Claude Desktop's model list from that `availableModels` value. The `desktop` block sets three Claude Desktop keys directly by their flat names. Its presence also opts the `eng-contractors` policy in to `/user/bootstrap`, the endpoint where Claude Desktop fetches its configuration.